**Needs vault** on the MCP server card in the Claude Console calls for no action when the server is the sample from the MCP tunnels quickstart. The same goes for **Connect**. MCP tunnels, in research preview on Claude Platform, let Claude call a private MCP server, and the quickstart's sample server requires no authentication. A developer who sees either prompt while adding the tunnel to a new agent can ignore it and go on to select an environment.